The pickup-scheduling assistant of a laundry service obtains SPIRE tokens for its internal routing system as well as for Claude. During a test, a token meant for the routing system is accepted by the Claude API token exchange.

The cause is a Workload Identity Federation rule with no `audience` matcher. Such a rule accepts JWT-SVIDs (SPIFFE's signed workload tokens) issued for any audience, even those the workload requested for unrelated relying parties. A SPIFFE federation rule should always require `audience`:

```json
"match": {
  "subject_prefix": "spiffe://prod.example.com/ns/inference/sa/worker",
  "audience": "https://api.anthropic.com"
}
```

The workload then has to request the same value, either in the spiffe-helper configuration or in its SPIFFE Workload API fetch call. With both sides set to `https://api.anthropic.com`, Anthropic rejects SVIDs that were issued for other relying parties, such as the routing system.